**Q: So if I hook Claude up to the Convex connector, it can look through my database and push a deploy for me, right? That's what I was hoping for.**

It can't do either. The tools in the Convex connector, listed in the Claude marketplace on claude.com, return instructions and reference material. They do not execute commands, modify projects, inspect customer databases or deploy applications. This applies to all four tools: `start_convex_app`, `add_convex_to_existing_project`, `get_convex_scaling_guidance` and `get_runbook`. For example, `start_convex_app` hands back a scaffold command without running it, and `add_convex_to_existing_project` supplies installation instructions without changing your files. The connector's role is to bring official Convex guidance for full-stack JavaScript and TypeScript applications into Claude.